**MCP value encoding: example `Mcp-Param-{Name}` headers**

Value encoding in the Model Context Protocol (MCP) Streamable HTTP transport (protocol version 2026-07-28) decides how a tool parameter appears in its `Mcp-Param-{Name}` header. The plain ASCII value `"us-west1"` is sent unchanged. Three other values are Base64-encoded: `"Hello, 世界"` contains non-ASCII characters, `" padded "` has leading and trailing spaces, and `"line1\nline2"` contains a newline. The four headers, in that order, are:

```text
Mcp-Param-Region: us-west1
Mcp-Param-Greeting: =?base64?SGVsbG8sIOS4lueVjA==?=
Mcp-Param-Text: =?base64?IHBhZGRlZCA=?=
Mcp-Param-Text: =?base64?bGluZTEKbGluZTI=?=
```